A team lead at a software consultancy has two junior developers starting on a Zoom project. She wants a strict, formal description of the data they will handle, and she also wants to know how long each of Zoom's two interfaces takes to learn.

The Zoom plugin's GraphQL reference, part of a partner-built plugin in Anthropic's knowledge-work-plugins repository, addresses both points in relative terms. A schema, the formal definition of an API's data and types, is optional for the Zoom REST API, where it takes the form of OpenAPI. For the Zoom GraphQL API (Beta), the schema is mandatory and strongly typed. The reference's example queries show those types in declarations such as `$userId: ID!` and `$from: DateTime!`.

On learning effort, the reference rates the curve as lower for REST and higher for GraphQL. The lead gets a required, typed schema with GraphQL, and her juniors face the steeper curve.